**Two things to confirm before automating Claude Tag**

Before writing code that sets up Slack channels or edits Bundles for Claude Tag, check the organization type and the header value. The organization has to be on Claude Enterprise, since no other kind has access. The interface is in beta, identified by the beta header value `experimental-claude-tag-2026-10-21`. This interface is the Claude Tag API, whose changes show up as Activity Feed events.